# Self-test: computer use calls and settings, with answers

These problems cover the computer use tool on the Claude API. The first three concern the `computer_toolset_20260801` toolset, where each action is a member tool that Claude names in a `tool_use` block. The last concerns the earlier `computer_20251124` version.

**Problem 1.** A form's fifth field must get focus, starting from the first, using only the keyboard and a single call. What do `name`, `toolset_name` and `input` contain?

*Answer.* The `key` member has a `repeat` parameter for pressing the same key several times:

```json
{
  "name": "key",
  "toolset_name": "computer",
  "input": { "text": "Tab", "repeat": 4 }
}
```

**Problem 2.** Your loop receives a block with `"name": "zoom"`, `"toolset_name": "computer"` and `"input": {"region": [100, 200, 400, 350]}`. What is Claude asking for?

*Answer.* It wants to inspect part of the screen at full resolution. The four numbers are the top-left corner (100, 200) and the bottom-right corner (400, 350), in full-screenshot pixels. The application returns that area as an image.

**Problem 3.** The toolset entry's `configs` never mentions `zoom`. Can the call in Problem 2 still occur?

*Answer.* Yes. Members absent from `configs` keep their defaults, and `enabled` defaults to `true` for each of the 17 members. The other per-member setting, `defer_loading` for tool search, defaults to `false`.

**Problem 4.** A service uses Claude Opus 4.7 for an ordinary desktop agent and for a high-volume job where cost is the main concern. Which `effort` suits each?

*Answer.* Claude Opus 4.7 supports computer use only through `computer_20251124`, which requires a beta header. For that tool, internal benchmarking suggests `high` as the default, which fits the ordinary agent. It suggests `low` for high-throughput or cost-sensitive workloads, which fits the volume job.